# Data dictionary notes: Claude Enterprise Analytics API fields corrected in November 2026

Attach these notes to any table that stores the fields below. On November 23, 2026, Anthropic described three undercount fixes, each with its own first affected day in UTC. None of them recounted earlier days, and values already pulled for the first day or later could change.

| Subject | First corrected day (UTC) | Status on November 23, 2026 |
|---|---|---|
| Web searches | November 17, 2026 | Live |
| Connector users | November 19, 2026 | Live |
| Project activity | November 20, 2026 | Scheduled for November 24 |

**`web_search_count`** (List User Activity endpoint, top level). The earlier count skipped some of the search tools that Claude uses in chats, so some searches were missing. The corrected value includes them and can be higher. Chat and Cowork unified accounts for most of the added searches.

**`individual_auth_distinct_user_count` and `managed_auth_distinct_user_count`** (Get Connector Usage endpoint). In chats reached by the session counting change (the new rule for when a chat in Chat and Cowork unified counts as a session), both fields left out people who had used a connector. After the fix, most organizations saw most of those users included, which means a gap can remain. Values can be higher, and a number can appear where the field was `null`.

**Comparing across the boundary.** A range such as November 15 to 21, 2026 mixes two days of old web search counts with five days of corrected ones. For connector users, the same range holds four old days and three corrected days.